A hospital pathologist hears that a colleague in the research wing is getting predicted protein maps from ordinary H&E slides through Claude. She wonders whether she could send in a current patient's slide to help settle a difficult diagnosis.

The Strand AI connector for Claude is not for that purpose. Strand AI's listing states: "Research use only. Not for clinical or diagnostic procedures." Using its Lattice predictions to support a patient's diagnosis falls outside what the connector is for. There is a second condition as well: "Slides must be de-identified." Her colleague's research use fits the terms as long as every whole-slide image has been de-identified before upload. If the pathologist later joins a research study, she could use the connector for that work under the same two rules.